Before his research agent's long conversation gets compacted, Viktor saves a copy of his notes to a network drive. One day the drive was slow, the save never finished, and compaction went ahead anyway. He would rather it had not.

The save runs in a `PreCompact` hook callback in the Claude Agent SDK. `PreCompact` belongs to a group of three events, with `Notification` and `PostModelSwitch`, where a timeout does not hold anything up: Claude Code cancels the callback, logs the failure and continues. That explains what Viktor saw.

To block compaction when a `PreCompact` callback times out, he sets `onFailure: "block"`. If the save just needs longer, he can also raise the `timeout` field, measured in seconds, on the `HookMatcher` that registers the callback.